**Our CI jobs authenticate with GitHub Actions tokens. If self-hosted Claude Managed Agents starts cleanly after we upgrade from 0.17.0, does that prove our sign-in config is safe?**

It doesn't. GitHub Actions, like Google, uses one `issuer_url` for all of its customers, so people outside your organization can obtain valid tokens from it. Nothing but your `roles` entries keeps those people out.

The new release refuses to start when it finds certain unsafe entries, but its check doesn't catch all of them, so a clean start leaves the question open. For any upgrade from 0.17.0 or earlier with a shared provider like this, edit the provider's issuer entry so that it follows the documented rules for providers that other organizations share.